While racing to get her veterinary-supply ordering tool out the door, Olga made dozens of design choices that she never wrote down, and the reasons exist only in her head. She now wants her coding sessions to begin with that context already in place. Anthropic's Founder's Playbook, a guide to building an AI-native startup, advises Launch stage founders to document the architectural decisions made during the MVP (minimum viable product) stage in a file called `CLAUDE.md`.

According to the guide, getting those decisions into a `CLAUDE.md` ensures that every future Claude Code session starts from a shared understanding of how the system was designed and why. It places this step alongside technical debt remediation: when Olga audits her codebase with Claude Code and sequences the fixes with Claude, that is also the moment to record the decisions she had no time to write down earlier.